**Am I right that an account can be "significant" for SOX scoping even when no single error in it would be material?**

Yes, under the definition in the audit-support skill of Anthropic's finance plugin. For SOX 404 scoping, the skill treats an account as significant if there is more than a remote likelihood that it could contain a material misstatement, "individually or in aggregate." Several smaller misstatements that are material when added together therefore count. The test also concerns likelihood, so no misstatement needs to have been found. The skill adds that significance and materiality are context-specific concepts ultimately assessed by auditors.